`sandbox_egress_restricted` is the `error.details.error_code` value that the Claude API endpoint `POST /v1/organizations/external_keys` returns with HTTP status 403. It indicates that the request came from a Claude sandbox with restricted network access, which is not allowed to make this request. Resolve it by sending the call from outside the sandbox, or from a sandbox with unrestricted network access.